**Where a Claude Code mod should put something the user must answer**

A question that needs the user's reply may never be seen if a Claude Code mod shows it solely in the band above the prompt. In the terminal, the user can collapse that band, and expanding it is beyond the mod's control. The collapsed state survives `/clear` and ends only when the user expands the band or when Claude Code next starts, so such content needs a second place to appear.